A complex financial analysis can span many conversations with Claude, and the same 10-Ks, investor presentations and financial models may be needed in each one. Uploading those materials to a knowledge base lets Claude refer to them across conversations and maintain context. Claude's projects feature provides that knowledge base. Users of Claude for Financial Services are advised to give each deal or investment thesis its own project, to organize analysis phases in dedicated project spaces, and to name things clearly for easy reference.